**Q: I'm new to all this. Claude showed me a helpline and something called a safety plan. If the helpline has a queue, is there anything useful I can do until someone picks up?**

Yes, you can complete the safety plan digitally while you're waiting to speak with a responder. It's provided by Koko, a nonprofit, and is one of the two kinds of crisis support Claude may display. The plan is a short, personal guide covering your warning signs, things that help you cope, people you can reach out to, and ways to make your surroundings safer.

It takes about five minutes, guides you one step at a time, and needs no account. It isn't a substitute for crisis support, so keep trying the helpline, and contact emergency services if you're in immediate danger.